When `schema_enforcement_failed` is the `stop_reason` of a Claude Messages API response, nothing in that response should be used. Discard all of it, and do not run the tool calls it contains. The value can appear on models later than Claude 5.5, in the rare case that output from structured outputs or strict tool use does not match the schema. In Python, test for it before any tool is executed:

```python
if response.stop_reason == "schema_enforcement_failed":
    # Discard the response; don't run its tool calls
    return None
```